**Q: Our bootstrap server sends one config to Windows, Mac and Linux machines. How do I give each a different status line program path?**

In Claude Desktop on third-party (3P), add `platformOverrides` to `sessionStatusLine`, with a `command` under `win32` (Windows), `darwin` (macOS), or `linux`. The top-level `command` is still required and runs on any system you don't list:

```json
{
  "sessionStatusLine": {
    "command": "/opt/example/bin/status-line",
    "platformOverrides": {
      "win32": { "command": "C:\\Program Files\\Example\\status-line.ps1" }
    }
  }
}
```

Check versions first. Claude Desktop versions before 4.16336.0 reject the whole key when it contains `platformOverrides` and show no status line, so add it only after every device has updated. In a macOS profile, a Windows registry policy, or the Linux configuration file, set only `command`.